A bioinformatics engineer is preparing a short guide for colleagues who will start asking Claude questions about drug targets and diseases. Before writing it, he wants to know exactly which operations the drug-target connector exposes, so the guide uses the correct names.

The Open Targets connector in the Claude marketplace, an MCP for the Open Targets Platform, lists four tools:

```
get_open_targets_graphql_schema
search_entities
query_open_targets_graphql
batch_query_open_targets_graphql
```

Three of the four names refer to GraphQL: one for the schema, one for a query and one for batch queries. The remaining tool, `search_entities`, is named for searching. The platform behind these tools holds annotation on targets, diseases/phenotypes, drugs, variants, GWAS and molecular QTL studies, and credible sets. His guide can copy the four identifiers as written and point colleagues to "Add to Claude" on the Open Targets listing.